Newer versions of Claude's web search tool, from `web_search_20260209` on, lack default eligibility for Legacy ZDR, EFS ZDR and HIPAA readiness. The cause is dynamic filtering, in which code filters results before they reach the context window. The tool itself qualifies for Zero Data Retention (ZDR), though restrictions apply to Covered Models. To stop the filtering and have search called directly, change who may call the tool in the Messages API request, here in Python:

```python
tools=[{"type": "web_search_20260318", "name": "web_search", "allowed_callers": ["direct"]}]
```

The switch is `"allowed_callers": ["direct"]`.